**My plugin came back marked "Caution" in Claude Desktop. That means it's been blocked, doesn't it?**

No, you can still use a skill or plugin marked **Caution**. The label comes from skill scanning in Claude Desktop on third-party (3P), which checks skills and uploaded plugins for signs of malice. **Caution** means that the scan found something that could be unsafe but couldn't confirm that the skill or plugin is unsafe. In Claude Desktop 20.3155.0 or later, it can also mean that the skill or plugin contains certain files that the scan can't open, such as programs. The results that stop you from using a saved version are **Blocked** and **Not reviewed**.